**The compliance workflow in Claude for Financial Advisors**

The compliance workflow in Claude for Financial Advisors pre-checks client-facing drafts against the SEC Marketing Rule. It flags what the firm's CCO (chief compliance officer) should see and suggests rewording and disclosures. The advisor receives two things: a working file for the CCO and a clean redraft. Anthropic cautions that this is a pre-check ahead of the firm's review and is not an approval.